The supervision reminder is the last of the verification habits in `/ramp`, the student onboarding skill of the legal-clinic plugin in Anthropic's claude-for-legal repository. It covers what gets reviewed before it goes out, and how. The skill holds only a placeholder for it, `[Supervision reminder per CLAUDE.md style]`, because the content follows the supervision style recorded in the clinic's configuration file:

```
~/.claude/plugins/config/claude-for-legal/legal-clinic/CLAUDE.md
```